**What does a voice profile in the Small Business plugin look like? Is there a fixed layout?**

There is a template in `voice-profile.md`, a shared file in Anthropic's Small Business plugin:

```
## Voice profile — <owner name>
Built:    <date>  ·  Sources: <n> sent emails, <other sources>
Updated:  <date> — <what changed>

Greeting:      <exact form>
Sign-off:      <exact form>
Sentences:     <short/medium/long>, average <n> words
Contractions:  <yes/no>
Exclamations:  <never | rare | frequent>
Ask timing:    <line number where the ask typically lands>
Calls it:      <what they call their own product or service>
Formality:     <description>

Characteristic phrases:
  <phrases they actually use, verbatim>

Never uses:
  <phrases absent from every sample>

Sample, verbatim:
  <one real short email of theirs, as a reference point>
```

The Built and Updated lines record dates, sources and changes. Eight style fields follow, and the profile closes with the owner's verbatim phrases, the phrases they never use, and one real short email quoted as a reference.